A landscape gardener with seasonal allergies wants to plan his week around what is in the air. A single overall number wouldn't help him much, because grass bothers him far more than trees do.

The Pollen Forecast widget in the Tomorrow.io Weather MCP App reports three kinds of pollen: tree, grass and weed. The app's listing in the Claude marketplace gives allergy planning as the widget's purpose. With levels shown for each of the three types, the gardener can look at the grass level in particular. He gets the widget by asking about pollen in a Claude conversation and naming the place where he'll be working. According to the listing, every widget in the app uses real-time data, works for any named location, and is rendered by Claude automatically.